The Claude parent organization, which holds a company's linked Claude Console and Claude Enterprise organizations, is home to three things. Single sign-on is set up there for all linked organizations. Certain features, the Compliance API among them, are turned on once for the parent and apply to every linked organization. Groups, which connect Claude Enterprise members to custom roles, belong to the parent too. A company with Claude Enterprise normally has a parent organization.